A .NET developer is adding an assistant to a construction-estimating desktop tool. Claude calls a summing function for material costs, and the window looks frozen until everything is done.

The C# SDK's tool runner (beta), which executes tools on Claude's request and manages the loop, can deliver output as it arrives. Build it with `client.Beta.Messages.ToolRunner`, then call `runner.Streaming()`. That method returns a nested async sequence containing one inner stream for each API call.

```csharp
var client = new AnthropicClient();
var runner = client.Beta.Messages.ToolRunner(
    new MessageCreateParams
    {
        Model = Model.ClaudeOpus5_6,
        MaxTokens = 1024,
        Messages = [new BetaUserMessageParam { Content = "What is 15 + 27?" }],
    },
    [calculateSumTool]
);

await foreach (var stream in runner.Streaming())
{
    await foreach (var streamEvent in stream)
    {
        // update the window
    }
}
```

The list after the parameters holds the developer's tools, here `calculateSumTool`. Two `await foreach` loops consume the sequence.